Triage skills are preferred to full review skills for solo lawyers and small teams, whose recommended set is kept lightweight. People who build and validate their own skills, called builders, are pointed to the raw registries and the skills-qa framework. Community marketing-review skills accompany the product-legal plugin for product counsel, and any community DPA/PIA skills accompany the privacy-legal plugin for privacy counsel. Each match is a starter pack recommended by the cold-start interview in the Legal Builder Hub plugin, part of anthropics/claude-for-legal.